Picture a job that needs Claude Opus 4.8 to write about 200K tokens in a single response. A synchronous Messages API call cannot deliver that much, since its limit for this model is 128K output tokens. The length does fit under the 300K ceiling available in beta for batch work. To use that ceiling, send the job through the Message Batches API and add the beta header `output-300k-2026-03-24`.